**I've built a few dashboards where the charts updated on a filter but the headline numbers went stale. I assume the build-dashboard skill refreshes everything together?**

Your assumption holds. In the build-dashboard skill from the data plugin in Anthropic's anthropics/knowledge-work-plugins repository, a single `applyFilters()` method reads all the filters, which in its template are region, category, start date and end date. It rebuilds `this.filteredData` from `this.rawData`, dropping any row that fails an active filter, and then redraws the KPI cards (the headline numbers), the charts and the table:

```javascript
this.filteredData = this.rawData.filter(row => {
    if (region && row.region !== region) return false;
    if (category && row.category !== category) return false;
    if (startDate && row.date < startDate) return false;
    if (endDate && row.date > endDate) return false;
    return true;
});

this.renderKPIs();
this.updateCharts();
this.renderTable();
```